**Which tools does the PlaceCall plugin expose?**

PlaceCall's listing in the Claude marketplace shows five tools:

- `answer_question`
- `get_call_result`
- `place_call`
- `prepare_call`
- `suggest_places`

These are the tools that the plugin provides. PlaceCall itself places real outbound phone calls to US businesses on your behalf and returns a structured result, which covers whether the task was completed, what the business said, and a transcript. It can also suggest businesses to call, and it asks you in the chat when a business raises something your request didn't cover.